Before paying for her own Claude subscription, a graduate student in history wants to read the agreement she would be accepting. She sees several legal pages and policies from Anthropic and is unsure which one covers an individual plan like the one she has in mind.

Her plan is Claude Pro, and the document she needs is Anthropic's Consumer Terms of Service. Claude Pro is a subscription to one of Anthropic's consumer services, so it falls under those terms. Anthropic itself used Claude Pro as its example of a consumer service when it summarized the terms update that took effect on May 1, 2024. That update clarified how subscribers can pay for and manage a subscription purchased via an app, which is relevant if she buys Claude Pro that way. Her next step is to read the Consumer Terms of Service from start to finish.